# Reading the events of a self-hosted Claude Managed Agents session

A session reports its progress as a stream of typed events. A small Python reader for a self-hosted Claude Managed Agents server handles four types:

| `event.type` | What the reader does |
| --- | --- |
| `agent.message` | Prints `block.text` for each text block |
| `session.error` | Prints the message and continues |
| `session.status_idle` | Stops, unless the stop reason is `requires_action` |
| `session.status_terminated` | Stops |

```python
def read_reply(stream):
    for event in stream:
        match event.type:
            case "session.status_terminated":
                break
            case "session.status_idle":
                if event.stop_reason.type != "requires_action":
                    break
            case "session.error":
                print(event.error.message if event.error else "unknown")
            case "agent.message":
                for block in event.content:
                    if block.type == "text":
                        print(block.text, end="")
```

The `stream` argument is the object opened by `client.beta.sessions.events.stream(session_id)`.

An error is not a stopping point, because the server is able to retry a failed model call and bring the turn to its end. The conditional expression covers an event with no `error` object.

Idle has two meanings. With `requires_action` as the stop reason, the session is paused for a tool call, and what lifts the pause depends on the call. A custom tool call or a confirmation request waits for your code, which alone can answer it, and `read_reply` as written doesn't. A call to a worker-run tool like `bash` causes this pause only after about 3 minutes with no worker taking it, and it ends when a worker returns the result.

The loop can also end without reaching either `break`. Ten minutes with no events allows the server to close the stream, even with the agent still busy, and `read_reply` doesn't reconnect.